Noor, a site reliability engineer, is puzzled. Her automation's token carries the organization-admin permission, and she had assumed that this alone would let it perform any administrative action.

The Anthropic Terraform provider (public beta) addresses this in the reference for its `anthropic_service_accounts` data source. The description of `organization_role`, the attribute holding a service account's org-level role, says: "A token with `org:admin` scope can do only what the service account's roles allow." The scope therefore does not lift the token beyond the account's roles, and Noor's first step is to check the role, which is either "admin" or "developer":

```hcl
data "anthropic_service_accounts" "all" {}

output "roles" {
  value = [for sa in data.anthropic_service_accounts.all.items : "${sa.name}: ${sa.organization_role}"]
}
```

The same description adds that "Rules granting `org:admin` are managed in the Console." If Noor needs to work on those rules, the Console is the place to go.